**Some `tool_use` blocks have a `caller` field that names code execution. Does my async tool loop treat them like the others?**

No, they need their own path. With programmatic tool calling in the Claude Messages API, that `caller` value means Claude's code made the call. Such a call can't be async, so a running result (one that reports the call as still working) isn't an option. Finish the work and answer with a final result.

The message that carries this final result can also include a late result for a different call that is async. Leave the user's text out of it for now: while a run of Claude's code is unfinished, the `user` message can contain only `tool_result` blocks.